**Rewording an old user turn before resending it**

A chat backend stores its own transcript, rewrites an earlier message between requests, and returns the model's thinking blocks with the next call. On Claude Fable 5.2 that call is rejected with status 400, because the thinking that follows the edit is no longer valid. Changing `system` or `tools` between requests has the same result. A team that leaves history to the Claude Agent SDK, Claude Managed Agents, Claude Code or claude.ai has nothing to adjust. The mechanism behind the rejection is the prefix check.